"Nothing came up, so can you just confirm we're good to launch?" a brand protection manager asks Claude after checking a name for a new snack line.

The `clearance` skill (`/ip-legal:clearance`) in Anthropic's claude-for-legal ip-legal plugin will not give that confirmation. The first item on its list of things it does not do is "Conclude a mark is clear," followed by "Ever. The loudest guardrail in the plugin." The skill is a first-pass triage that produces a flag list. By its own account, a "no obvious conflicts" result means only that the triage didn't find anything, and clients have been sued over marks that passed a knockout search. A clearance opinion requires a full professional search and the judgment of registered trademark counsel, so the manager's question goes to an attorney.